# Questions and answers on FORMS.md in the anthropics/skills pdf skill

*May Claude begin by writing code to fill a PDF form?*

No. FORMS.md, in the pdf skill of Anthropic's anthropics/skills repository, tells Claude to complete its steps in order and not to skip ahead to writing code.

*What comes first, then?*

A check for fillable form fields. Claude is told to run `python scripts/check_fillable_fields.py <file.pdf>` from the directory of FORMS.md, and the result sends it to either the "Fillable fields" or the "Non-fillable fields" instructions.

*How does Approach A find the place to write on a non-fillable form?*

Approach A, "Structure-Based Coordinates", has Claude read form_structure.json, a file of labels, lines and checkboxes extracted from the PDF. An entry area starts after its label ends, by the rule x0 = label.x1 + gap.

*What if one label appears as several text elements?*

Adjacent elements that form a single label are treated as a label group. The skill's example is "Last" + "Name".

*How are rows and checkboxes recognized in Approach A?*

Labels with similar `top` values belong to the same row. For checkboxes, Claude uses the coordinates in the structure file directly.

*Is y measured the same way throughout the skill?*

It is not. In Approach A, y=0 is at the top of the page and y grows downward. For fillable forms, the `rect` bounding boxes reported by `extract_form_field_info.py` place y=0 at the bottom of the page.